Twenty rows is the checkpoint at which Claude must pause and show its work to the human, ahead of any fan-out to parallel agents, when it builds a table of per-site translation answers for a language migration. Complex cases come first, and every proposed answer rests on tracing the value's real flow and citing call sites for its creation, its changes and its escape. Anthropic's Claude Code Migration Kit sets these rules in its gap inventory prompt.